# Shaping plugin discovery in Claude Code with managed settings

An organization that runs its own plugin marketplace for Claude Code can influence which plugins Claude Code recommends and what users read about trusting a plugin. Two keys handle this, and both work only in managed settings, the settings an organization deploys.

**Suggestions.** `pluginSuggestionMarketplaces` is an array of marketplace names. Plugins from a listed marketplace may be offered as contextual install suggestions, which show up in spinner tips and pinned at the top of the **Discover** tab in `/plugin`. Each suggestion originates in the `relevance` declaration that a plugin carries in its marketplace entry. The key is unset by default, and in that state no marketplace-declared suggestions surface. Built-in tips for Anthropic's plugins are separate and can appear whatever the key holds.

Listing a name is not enough by itself. The marketplace has to be registered on the machine, and the same managed settings have to declare the source it was registered from, in that name's `extraKnownMarketplaces` entry or in `strictKnownMarketplaces`. The official marketplace is the exception and needs no declaration.

**Trust text.** `pluginTrustMessage` is a string that Claude Code adds to the plugin trust warning in the `/plugin` details pane. A typical use is telling employees that plugins from the internal marketplace are vetted. With the key unset, which is the default, only the standard warning appears.

This `managed-settings.json` sets both and declares the repository that the `acme-corp-plugins` marketplace is registered from:

```json
{
  "pluginSuggestionMarketplaces": ["acme-corp-plugins"],
  "pluginTrustMessage": "All plugins from our marketplace are approved by IT",
  "strictKnownMarketplaces": [
    { "source": "github", "repo": "acme-corp/approved-plugins" }
  ]
}
```